**Opus for planning, Sonnet for the rest?**

*I like Opus when Claude Code is working out a plan, but I'd rather have Sonnet do everything else. Switching by hand each time is tedious. Is there an automatic way?*

There is a setting for this split. Claude Code 1.0.77, released August 14, 2025, introduced Opus Plan Mode, a new option in the `/model` command. With it selected, Claude Code ran Opus only in plan mode and used Sonnet otherwise. One exception is worth knowing: version 2.1.361 (January 6, 2027) added a notice for when the `opusplan` alias plans with Sonnet, as it does in conversations past 200K tokens and where Opus isn't allowed.